A team lead at a company making greenhouse-monitoring dashboards is reorganizing the internal wiki. One messy list mixes links that engineers should study with links meant to be fed to an AI model, and people keep opening the wrong kind.

Claude Platform's "Additional resources" page (https://platform.claude.com/docs/en/about-claude/additional-resources) already draws this line, and the wiki can copy its two groups.

"Learning resources" has five entries: Quickstarts, Courses, Claude Cookbook, Use case guides and Glossary. They offer deployable applications, step-by-step lessons, replicable code samples, in-depth production guides, and key terms and concepts.

"Resources for AI ingestion" has two entries, both made for a model to take in. One is the API primer for Claude ingestion, a concise API guide meant for Claude. The other is llms.txt, a documentation index optimized for LLMs (large language models).

The lead can create two wiki headings with those names and sort the seven links accordingly.